**I'm new to this. I hooked some tools up on the claude.ai website. Is there a way to use them from Claude Code as well?**

Yes, and no extra installation is needed. MCP (Model Context Protocol) servers that you add in claude.ai are called connectors, and they become available in Claude Code automatically once you've logged in with your claude.ai account. The condition is that the claude.ai subscription login is the active authentication method; with an API key or a third-party provider active, connectors aren't loaded.

To view and manage them, enter this at the Claude Code prompt:

```text
/mcp
```

Connectors appear in the server list with indicators showing that they come from claude.ai.